Going straight from drafting a threat model to a scan, a triage, or another Claude Security plugin command skips a step. Once Claude is done with `/claude-security:threat-model`, including saving the draft and writing any preconditions file that you chose, one Claude Code command should come before the next plugin command. That command is `/clear`.